The owner of a small contract manufacturer types a request late one evening: "Set this up so the report runs every day before I get in." He expects a confirmation.

Claude for Manufacturing, a plugin in Anthropic's claude-plugins-official repository, is not meant to give one. Its scheduling document says that when a customer asks the plugin to schedule something, the honest answer is to explain what the run needs and how to trigger it on the customer's side.

The reason is that a plugin ships skills, markdown that shapes how Claude works, and cannot schedule itself. It provides a morning-report run that is safe to execute unattended, and the owner provides the trigger. He can use Claude Code's own scheduling where it is available to him, have cron, systemd timers or Task Scheduler invoke Claude headlessly, or say "morning report" himself.